The Make tab in the Claude Duet (research preview) phone app is where finished work appears. Claude Duet is a proactive agent that can take on larger jobs and return the results as files you can review and edit. A research brief, a financial model, a slide deck, and a dashboard are examples of what shows up in Make.